**Q: After I accept a plan in Claude Code, does it just change everything without asking me?**

That depends on your permission mode. When the plan from plan mode looks good, you select "approve" and Claude starts working through the plan's list items. The permission mode then decides how it proceeds, in one of three ways:

- Claude asks you at each step.
- File edits are accepted automatically.
- Claude runs in auto mode, where a background safety check screens most actions.

Note that the auto mode check covers most actions, not every one. To be consulted throughout, use the mode that asks at each step.